"Cyber at the Frontier, Level 1," Anthropic's virtual workshop on using Claude for defense, is aimed at people with little experience of AI in security work. Anthropic describes the intended attendee this way: "You're new to using AI for security work, or you've only used it to read reports and sort alerts." The workshop is free and runs for 90 minutes.